# A search-and-replace script, and the name it gets wrong

An operator of self-hosted Claude Managed Agents on Kubernetes proposed a helper that rewrites standard commands for an older cluster:

```bash
sed 's/cma-server/cma-onprem/g'
```

The motivation is sound. The cluster was first installed at 0.15.0, and releases up to that one used `cma-onprem` where later ones use `cma-server`. Its server values file contains `earlierNames: true`, which preserves the earlier object names through each upgrade.

**Where the script works.** The server's Deployment and Service turn from `cma-server` into `cma-onprem`. The migration Job `cma-server-migrate` becomes `cma-onprem-migrate`, and each environment's Job `cma-server-environment-<name>` becomes `cma-onprem-environment-<name>`. Two Secrets also convert cleanly: `cma-server-db` (database password) to `cma-onprem-db`, and `cma-server-upstream` (inference provider's credential) to `cma-onprem-upstream`.

**Where it produces a wrong name.** The Secret for the server API key and encryption key is `cma-server-keys` under standard naming. The script would emit `cma-onprem-keys`, but the object on this cluster is `cma-onprem-server`.

**Where it changes too much.** `earlierNames` has no effect on the `cma-server` namespace or the `cma-server-image` image. The script would rewrite both, and the resulting commands would no longer name them correctly.

**What it can't add.** Rewriting commands does nothing for sandbox values files. Any of them that sets `egress.mode: gateway` has to name the server's two Services, and `helm upgrade` fails when they're absent. For this cluster the values are:

```yaml
egress:
  gateway:
    serverService: cma-onprem
    serverEgressService: cma-onprem-egress
```

The suggested change is to replace the pattern with an explicit lookup table of the six objects and to leave the namespace and the image alone.